Pressing Tab in a Claude design system never lands on a live component preview, which means those previews can't be operated by keyboard; the name and notes of each component remain readable. Other navigation in this beta feature does have keys. The view shows a list of sections next to the open section. To enter a section from the list, press Return on it. To jump between the list and the section, press Cmd+F6 (Ctrl+F6 on Windows). To undo a change while outside a text box, press Cmd+Z (Ctrl+Z on Windows).